**Claude Tag: "This is a shared Slack Connect channel, and here I only act on requests…"**

In a Slack Connect channel, which is a Slack channel shared between companies, Claude Tag may send a reply that only you can see. If it starts "This is a shared Slack Connect channel, and here I only act on requests from people in the host organization with a connected Claude account", the company that set up Claude in that channel has limited Claude to its own members. Claude Tag is the Claude app that responds to `@Claude` mentions in Slack.